A helpdesk lead receives several tickets in one afternoon. Developers on different teams report that plugins newly enabled on their claude.ai accounts no longer reach Claude Code in the terminal, and none of them changed anything locally.

With many people affected at once, the organization's configuration on claude.ai is worth checking. Claude Code normally syncs the plugins that a person or their organization turns on at claude.ai, loading each as `<name>@synced`. If the organization turns off the **Plugins and skills** setting on claude.ai, that syncing stops.

The lead should ask whoever administers the organization whether **Plugins and skills** was switched off. Another organization-level cause to ask about is `syncClaudeAiPlugins` set to `false` in Claude Code managed settings, which also halts the downloads for terminal sessions.